Ngozi is writing an internal runbook for her company's platform team. One chapter has to explain which calls control the link between a service account and the workspaces attached to it, and she wants a complete list before she starts.

The Claude API's beta API reference groups these calls under the organization's service account Workspaces endpoints. There are three operations:

- **Add Workspace To Service Account**, a `POST` request
- **List Workspaces For Service Account**, a `GET` request
- **Remove Workspace From Service Account**, a `DELETE` request

All three share the base path `/v1/organizations/service_accounts/{service_account_id}/workspaces`, and the removal call appends `/{workspace_id}`. Her runbook also needs one line on credentials, since the rule is the same for each operation: an OAuth access token with the `org:admin` scope is required, and Admin API keys are not accepted.